An LLM student juggling several courses wants to know what a study tool will actually keep track of for him, and whether his early answers lock him in. The law-student plugin in Anthropic's claude-for-legal repository maintains five things: his profile (classes, exam dates, weak areas and learning style), a study plan, per-subject outlines, flashcard buckets, and a practice-exam log.

The plugin's cold-start-interview skill, which handles setup, learns his study style, subjects and exam schedule and writes them into a plain-text file. The plugin reads that file every time, which is how its commands come to work the way he studies rather than the way a generic template does. His answers are not permanent: the skill has Claude tell him during orientation that everything can be changed later. Setup covers help with outlines, case briefs, cold-call prep, exam forecasts and bar prep.